**Q: The server I connected exposes a long list of tools and I only want Claude using a few. Isn't it all or nothing once a connector is added?**

It isn't. Remote MCP (Model Context Protocol) servers often expose multiple tools with varying capabilities, and Claude lets you control which ones it is allowed to use. Open Settings in Claude Desktop or Claude in the browser, click "Connectors", then click your connected server. There you can enable or disable specific tools, set usage limits and configure other security parameters according to your needs. Configuring these permissions ensures that Claude only performs actions you have explicitly authorized.